**One-pass code review with Claude Sonnet 5: how do I define what's worth reporting?**

*No budget for a second stage. I wrote "only report important issues." Good enough?*

"Important" is a qualitative term, and it's the kind to avoid here. If you want Claude Sonnet 5 to self-filter, meaning find bugs and decide which to report in a single pass, spell out the reporting threshold concretely. This example wording does it:

```text
report any bugs that could cause incorrect behavior, a test failure, or a misleading result; only omit nits like pure style or naming preferences.
```

That version names the consequences that qualify a bug for the report, and it names the narrow category Claude Sonnet 5 may leave out: nits such as pure style or naming preferences.